State supplements figure in two parts of the employment-legal plugin in Anthropic's Claude for Legal. When a handbook changes, the changes are diffed and their impact on state supplements is flagged by a skill with no slash command, named handbook-updates. When an employment policy needs to be written, together with its state supplements, the draft comes from the command `/employment-legal:policy-drafting`.